Priya runs a small wealth-advisory practice and already uses Claude for drafting client notes. She wants to find out whether a financial news provider can be added to Claude, one that covers markets worldwide as events happen.

One option she can look at is MT Newswires, a plugin listed in the Claude marketplace. On its listing page, MT Newswires describes itself as a "Trusted real-time global financial news provider." That description is the company's own, and it names the two things Priya asked about: news in real time and coverage that is global.

The listing sits at claude.com/marketplace/plugins/mt-newswires and carries an "Add to Claude" link, which opens in a new tab. Priya can read the description there and follow that link if she decides to add MT Newswires to Claude.